A new sales operations analyst inherits a forecasting spreadsheet and a 40-slide deck. He needs to understand them before touching anything, and he wants to check where each explanation comes from.

Claude for Google Workspace suits this. The extension, in beta for Pro, Max, Ultra, Team, and Enterprise plans, adds a Claude sidebar to Google Docs, Sheets, and Slides, and it can answer questions about the open file without editing it. Answers cite where they came from, so he can verify them.

In the spreadsheet he asks, "What changed between the Q2 and Q3 tabs?" In the deck he asks, "Which slides mention pricing?"

He can also use the connectors his organization has already set up in Claude from inside the same sidebar. Enabling them is an optional step after he signs in with his Claude account.